The Anthropic API is the default provider of model inference for sessions in a Claude Code self-hosted environment, where cloud sessions execute on your own hosts. Anthropic's control plane delivers the API endpoint to each session. The session then authenticates with an OAuth token that Anthropic issues and that is scoped to that session. Sending model requests to your own cloud account is a separate option. Self-hosted environments are a public beta on Team and Enterprise plans, turned off by default.